Many command-line tools and SDKs authenticate through an environment variable. When an agent in Claude Managed Agents needs such a tool, or another service that authenticates the same way, the secret has to be supplied to the agent's sandbox securely. Vaults cover this case with environment variable credentials, a credential type added on June 9, 2026.